**Decision guide: which Claude for Financial Advisors skill fits the meeting?**

Several skills in the Claude for Financial Advisors plugin for Claude Cowork serve client reviews. The choice depends on the subject and on whether the meeting is still ahead.

**The meeting is a general client review.** Use pre-meeting. It needs a household name or email plus a timeframe, and it produces a complete meeting prep document for whatever period the review covers, whether quarterly, annual or ad hoc.

**The subject is alternative investments.** Choose alts-brief. It prepares a meeting-ready alternative-investments brief before a review, and it can do so for a client, household, IRA, trust, or named account. The alts book is pulled from the alts platforms iCapital, Addepar and CAIS.

**The subject is the estate plan or taxes.** Pick estate-and-tax-brief, which works at the household level. The brief begins from the CRM (Wealthbox, Redtail or Salesforce) with what was discussed and actioned since the last meeting, and it brings in the estate plan.

**The subject is the portfolio.** Run portfolio-rebalance-review for a client or household. Performance comes from the connected portfolio platform, which can be Orion Connect, Addepar or Envestnet/Tamarac. Holdings and tax lots come from the custodian.

**The meeting has already happened.** Turn to post-meeting. From a meeting held in the meeting-intelligence tool or the CRM, for example Zocks or Wealthbox, it produces next-best-action follow-up with no drafting required.